**I've been hand-rolling HTTP calls and retry loops to Claude in my Rust service. Can I drop all that, and how stable is the replacement?**

You can move to the Claude Rust SDK, which launched in public beta on December 16, 2026. Install it from crates.io:

```bash
cargo add anthropic
```

The SDK provides typed requests and responses, streaming, structured outputs, retries, pagination, and OpenTelemetry tracing, so it covers the request code and retry handling that you wrote yourself.

On stability, note the versioning rule: until version 1.0, minor releases of the Rust SDK can include breaking changes. Don't assume that a minor version bump is safe. Upgrade deliberately and test your service after each one.